Lena maintains an MCP server (a service that exposes tools to an agent) for her marketing team. When colleagues ask the agent what was said in a channel last week, it often misses her Slack tool, whose description reads only "Query Slack".

The agent is built on the Claude Agent SDK and uses tool search, the on-demand loading of tool definitions that is enabled by default on supported models and platforms. Search queries are matched against tool names and descriptions, and a generic description gives them little to match. Lena replaces it with "Search Slack messages by keyword, channel, or date range". Specific keywords like channel and date range match more queries than the bare "Query Slack", so the tool becomes a candidate for more of her team's requests.